**One plugin command that creates, reads, updates and deletes items**

Managing items through an MCP (Model Context Protocol) server from a single Claude Code command takes four tools, `create_item`, `read_item`, `update_item` and `delete_item`, each listed by full name (such as `mcp__plugin_api_server__create_item`) in the `allowed-tools` frontmatter. The body gives every operation a separate heading, and the last one requires the user's confirmation:

```markdown
## Update
Use update_item with item ID and changes...

## Delete
Use delete_item with item ID (ask for confirmation first)...
```

Anthropic's plugin-dev toolkit calls this "Pattern: CRUD Operations" in the mcp-integration tool-usage guide.